When sending a turn back to Claude Sonnet 5.5 in a tool-use conversation, include every `thinking` block unmodified, even though thinking was turned off with `"between_tools"`. The summary text inside those blocks is what Claude noted between one tool call and the next, and getting it is normal behavior for that thinking type. On the Claude API, these notes are called progress updates.